A freelance developer is wiring a small status report for a client whose agent sometimes stops. She can see that it halted, but she is unsure how deep to look for the details of a failure, and whether a hand-triggered stop carries any fields worth printing.

In the Anthropic Terraform provider's `anthropic_beta_deployment` data source, `paused_reason` explains why a deployment (a configured instance of an agent) is paused. Its two variants differ in shape. `paused_reason.error` contains another attribute named `error`, so the failed run's error sits at `paused_reason.error.error`. The other variant, `paused_reason.manual`, lists no attributes of its own, so there is nothing inside it to print. For a deployment paused with the `error` variant, the doubled name is the correct path:

```hcl
data "anthropic_beta_deployment" "client" {
  deployment_id = var.deployment_id
}

output "failed_run_error" {
  value = data.anthropic_beta_deployment.client.paused_reason.error.error
}
```